Onboarding material for a game studio's dialogue tooling team includes a hand-kept spreadsheet of Anthropic's model write-ups, gathered from chat messages and browser history. Nobody can say whether it is complete.

Claude Platform has an index to check it against. The documentation page titled "Model cards", at https://platform.claude.com/docs/en/resources/overview, links 23 documents with detailed documentation for Claude models. Of these, 21 are titled "System Card" and 2 are titled "Model Card", the latter covering Claude 2 and Claude 3. The documents themselves are hosted elsewhere: 22 are on www.anthropic.com, and one, the Claude Haiku 3.5 and Sonnet 3.5 System Card, is a PDF on www-cdn.anthropic.com. The team can replace the spreadsheet with a link to that page, or compare rows while remembering that some documents cover several models.